Two things bother Henrik, who manages a small equity portfolio. His picks keep turning out to be stocks that everyone else already holds, and he cannot say which of his methods has produced his winners. The idea-generation skill in Anthropic's anthropics/financial-services repository has advice on both. To avoid crowded trades, meaning positions that many investors share, it says to check three things: ownership data, short interest (the amount of stock sold short), and how many analysts cover the name. For the second problem, it says to track idea hit rates over time. The purpose is to learn which screens and approaches produce the best ideas. Henrik would run the three checks on each new candidate and keep a record of how ideas from each screen turn out.